An unattended job built on the Python Agent SDK may need to outlast an outage longer than Claude Code's normal retry allowance, where `CLAUDE_CODE_MAX_RETRIES` defaults to 10 and tops out at 15. One environment variable addresses this by having Claude Code continue retrying transient capacity errors. With Claude Code v2.1.199 or later, it also lifts the cap of 15 and makes `300` the default retry count for other transient errors. That variable is `CLAUDE_CODE_RETRY_WATCHDOG`, set to `1`.

```python
from claude_agent_sdk import ClaudeAgentOptions

unattended = ClaudeAgentOptions(
    env={"CLAUDE_CODE_RETRY_WATCHDOG": "1"},
)
```